**Both sides edited the same memory. Which one survives?**

*I assumed the last writer wins. In my Claude Managed Agents (beta) self-hosted sandbox, the agent edited a memory file, another session had updated that memory in the store, and my agent's text vanished after a sync.*

The rule favors the store. For a memory store attached with `access: "read_write"`, when a memory has changed both in the store and in the sandbox since the previous sync, the store's version overwrites the local file. The worker, which is the process on your host that syncs memory, applies this at its next sync.

Your agent's edit is lost, even though its tool call succeeded. The agent isn't informed. Look in the worker's log, where a warning is the only trace of the discarded change.